**Anthropic's phased-out IP addresses**

The phased-out IP addresses are five outbound addresses that Anthropic no longer uses for connecting to customer systems:

```text
34.162.46.92/32
34.162.102.82/32
34.162.136.91/32
34.162.142.92/32
34.162.183.95/32
```

Anyone who allowlisted them should delete them from their firewall rules or IP allowlist. Anthropic's current outbound IPv4 ranges are `160.79.104.0/21` and `153.61.208.0/20`.